The owner of a board game café wants a report showing which tools her assistant found for each lookup. Her developer needs to pair every lookup with its outcome and is tempted to simplify the stored blocks afterward.

With the tool search tool on the Claude API (Claude 4.5 and later models, such as `claude-haiku-5-5`), the outcome arrives as a `tool_search_tool_result` block:

```json
{
  "type": "tool_search_tool_result",
  "tool_use_id": "srvtoolu_01ABC123",
  "content": {
    "type": "tool_search_tool_search_result",
    "tool_references": [{ "type": "tool_reference", "tool_name": "get_weather" }]
  }
}
```

`tool_use_id` repeats the `srvtoolu_...` ID of the `server_tool_use` block that made the search, which gives the pairing. `content` is an object of type `tool_search_tool_search_result`, and each `tool_reference` in its `tool_references` array names a discovered tool in `tool_name`. The report can copy those names out, but the block stays in the message history as is.